Before committing a sprint to it, a product designer at a recipe app wants to find out whether Claude can rewrite ingredient lists for different serving sizes. Her current method is slow: she writes her test wording in a shared document, a developer runs it when he has time, and he pastes the answers back a day later.

The Workbench suits this job. It is the part of the Claude Console where users can experiment with Claude, so she can try her serving-size ideas there. The Claude Console is the account that an organization creates when it wants to build with the Claude API. If her company already has one, it can add her as a user on its team in the Console; if it doesn't, creating the account comes first.